**`create-project` output that an EFS platform keeps**

`aws bedrock create-project` makes the Amazon Bedrock project that belongs to one end customer of a platform offering Enterprise Frontier Safeguards (EFS). For a customer called Example Co:

```bash
aws bedrock create-project \
  --name example-co \
  --data-retention mode=aws_review \
  --region us-east-1
```

Two values in the response should be saved: the project's ID (stored as `PROJECT_ID`) and its ARN. The project serves this customer alone. Neither a project nor a user profile, the record identifying the customer to Anthropic, may ever be reused for another end customer.